Thirty clues into a puzzle, a crossword-setting tool learns that the grid is going to a British paper. The developer's instinct is to rewrite the system prompt, worrying that anything weaker will be ignored.

On Claude Fable 5.2, rewriting the top-level `system` prompt invalidates earlier reasoning: preserved thinking ties each `thinking` block to the system prompt, tools and messages before it. The Claude API offers an appended system message instead, placed after a user message:

```json
{"role": "system", "content": "Use British spelling in all clues and answers from now on."}
```

It carries system-prompt authority, so it is as strong as a re-rendered prompt. It also joins the record that later thinking blocks are checked against, so persist it and replay it. This plain form needs no beta on Claude Fable 5.2; only `clear_at` and the tool-change blocks do.